A contractor at an e-commerce firm started a long catalog-cleanup agent on Friday afternoon, then finished his engagement. The administrator removed his Google Cloud permissions, yet the agent kept working through product listings.

This is expected for Claude Managed Agents on Claude Models on Google Cloud (Anthropic managed), the Claude API that Anthropic runs behind a Google Cloud project. The access check happens at the moment a session or a deployment is created and is not repeated during execution. Taking Google Cloud access away from the creating identity therefore leaves a running session going.

Ending the cleanup requires acting on the session itself. The administrator sends it a `user.interrupt` event, sends no `user.message` event afterward, and waits for the status to become `idle`. The session can then be archived or deleted if nobody needs it.